Before approving a Terraform plan that removes Claude Platform resources, check which types it touches, because the consequences vary in Anthropic's beta provider. Ended API keys and irreversible archival follow from removing a workspace, declared as `anthropic_workspace`. Loss of the whole version history follows from removing a skill, declared as `anthropic_skill`. Effects for the remaining types are described on the Terraform Registry and on the provider's docs page about deletion protection.